Finding nothing counts as a success for one example action in the email-agent demo of `anthropics/claude-agent-sdk-demos` and as a failure for another. An action is a one-click chat operation whose TypeScript handler returns an `ActionResult`. The result `success: true` with "No urgent support emails found" comes from "Label Urgent Customer Support Emails". The result `success: false` with "No CEO weekly updates found in the last N weeks", where N is the `weeksBack` value, comes from "Summarize CEO Weekly Updates", which stops at that point without calling the AI.